**Two of our services create Claude Managed Agents sessions. One always gets `running` back and the other always gets `idle`. Same agent, same environment. What differs?**

Compare their `initial_events` arguments. That optional array holds events sent at creation, and it decides the starting status. A non-empty array starts the agent loop in the same call, so the session is created directly in `running`. Leaving the field out registers the session in `idle` and begins no work, and the sandbox is provisioned only when the session first needs it. An empty list counts the same as omitting the field. The service that sees `running` is seeding its sessions, for example with a `user.message`. The other passes nothing or `[]`, so its sessions wait for input.